**The setup wizard on the Vertex AI direct path**

`/claude-for-msft-365-install:setup` prepares Google Cloud for Claude for M365 on the Vertex AI direct path, where the Office add-in authenticates through Google OAuth and calls Vertex AI directly. The wizard walks the admin through creating a Google OAuth client in the GCP Console, a step that cannot be automated via CLI. It enables the Vertex AI API and captures the client ID and secret for the add-in manifest. Generating that manifest and handling Azure admin consent are part of the same run.